During a busy afternoon at his cloud provider, Tomás sees his Code session stay on its struggling model, while his team's scheduled report completes without trouble. He asks why only one recovered.

Claude Desktop on third-party (3P) 20.10192.0 or later switches models only for certain kinds of work. The triggers are provider responses: the model is overloaded, a server error occurred, or the model doesn't exist or isn't allowed. When one arrives, three kinds of work move to another model from the administrator's list without asking: a run of a scheduled task, a project chat, and the remaining chats and tasks in a project that has a project chat. Everything else keeps its model, which covers other chats, other tasks, and Code sessions. Tomás can pick a different model in the picker himself.